**Grant letters and fundraising clips**

Volunteers at small charities use two features of a fundraising app built on Claude Platform. In the first, they ask for a grant letter and then say things like "redo the second paragraph" or "make it about the food drive instead." In the second, they type a description of any scene and receive a video of it. The developer needs to classify both.

Claude Platform labels offerings promptable or non-promptable based on what end customers can do, and both features match typical promptable examples. The letter feature is an open-ended drafting tool: end customers request a document, then direct edits to any part of it, and get text on any subject they steer it to. The clip feature is a video generator: end customers describe any scene and get a video of whatever they described. The developer marks each one promptable.